Kwame maintains an old open-source library and is trying to find every place where a deprecated function is still used across a very large repository on his workstation. Opening files one by one is out of the question.

Desktop Commander, the Claude marketplace extension that connects Claude to a user's local files and terminal, includes a set of search tools for this kind of exploration. Its listing names four: `start_search`, `get_more_search_results`, `stop_search` and `list_searches`. As the names indicate, a search is started, further results can be fetched, a search can be stopped, and the searches can be listed. The listing counts exploring existing codebases and understanding complex repositories among the extension's main uses, so Kwame can ask Claude for the search in plain language.